Dmitri, an operations engineer, needs to try an edit to his agent's container of memories from a terminal. He has AWS credentials in environment variables and no application code nearby.

curl can call the beta Update a Memory Store endpoint of Claude Managed Agents on Amazon Bedrock and sign the request with AWS SigV4:

```bash
curl https://bedrock.$AWS_REGION.amazonaws.com/anthropic/v1/memory_stores/$MEMORY_STORE_ID \
    -H 'Content-Type: application/json' \
    -H 'anthropic-version: 2026-10-21' \
    -H 'anthropic-beta: managed-agents-2026-04-01' \
    --aws-sigv4 "aws:amz:$AWS_REGION:bedrock" \
    --user "$AWS_ACCESS_KEY_ID:$AWS_SECRET_ACCESS_KEY" \
    -H "x-amz-security-token: $AWS_SESSION_TOKEN" \
    -d '{}'
```

The `--aws-sigv4` option names the region and the `bedrock` service, `--user` carries the access key ID and secret key, and `x-amz-security-token` carries the session token. Dmitri sets `MEMORY_STORE_ID` to a `memstore_...` ID and replaces the empty body with any of the optional `name`, `description` or `metadata` parameters.